The treasurer of a small investment club has been asked to report back on a Claude add-on for Coinbase before anyone installs it. The members have one simple question: what actually comes in the package?

The Coinbase plugin's page in the Claude marketplace answers this under "What’s included." The plugin contains two skills, which are its named components. The first is called `coinbase`. It finds the right Coinbase product and loads that product's workflows. The second is called `coinbase-mcp`. It connects the hosted Coinbase MCP through native OAuth and verifies access.

The treasurer can tell the club that there are exactly two skills, `coinbase` and `coinbase-mcp`, and that the plugin as a whole is listed as read-only access to market data, authorized balances and holdings, and order history.